**Q: Our agency ships software updates itself. How do I stop Claude Desktop from updating on our Macs and Windows PCs connected to Claude for Government?**

On macOS and Windows, Claude Desktop downloads and installs its own updates by default. Turn that off in two places:

1. On the Claude for Government Config page, turn on **Block automatic updates**.
2. In each device's configuration profile, add `disableAutoUpdates` with the value `true` beside `bootstrapUrl`. On macOS and Windows the value is written as a string.

A Windows example showing those two values, which sit alongside the profile's other required keys:

```text
[HKEY_LOCAL_MACHINE\SOFTWARE\Policies\Claude]
"bootstrapUrl"="https://<claude-for-government-host>/gateway-api/user/bootstrap"
"disableAutoUpdates"="true"
```

The change takes effect after the app restarts. Turning automatic updates back on later requires undoing both.